Behind the office proxy, which inspects encrypted traffic, a QA engineer keeps hitting an SSL certificate error in Claude Code. A colleague passes along a trick: set `NODE_TLS_REJECT_UNAUTHORIZED=0` and the complaint goes away.

He shouldn't use it. That setting disables certificate validation entirely.

His error message says to set `NODE_EXTRA_CA_CERTS`, and that is the right route for anyone who sees that hint and sits behind a TLS-inspecting proxy or a private certificate authority (CA). He exports his organization's CA bundle, the file of certificates for the authorities the company trusts, and points Claude Code at it:

```text
NODE_EXTRA_CA_CERTS=/path/to/ca-bundle.pem
```

He replaces the placeholder path with the location of the exported file. Unlike his colleague's trick, this leaves certificate validation switched on while Claude Code uses the company's bundle.